For an image whose exact pixel size matters, such as a screenshot you plan to click on, a refusal is more useful than a quiet resize that shifts Claude's coordinates. The Claude Messages API lets each image block ask for that: when the marked image would have to be downsized for the model, the request is rejected with a 400 error. Rescale to the size named in the message and resend. The `document` block for PDFs doesn't accept this option. Request the oversized-image error by adding this field to the image block:

```json
"transformations": { "oversized_image": "error" }
```